**I want to close out finished Claude Managed Agents sessions but still read what happened for debugging. Delete is basically a soft hide, right?**

No, deletion in Claude Managed Agents (beta) is permanent. It removes the session's record, its events and its associated sandbox. The operation you want is archiving, which stops new events from being sent to the session and preserves its history. In the Python SDK, with `client` as your API client and `session` as the session to close:

```python
client.beta.sessions.archive(session.id)
```

An archived session has the status `terminated`. Reserve `client.beta.sessions.delete(session.id)` for sessions whose history you no longer need. Neither operation works on a `running` session.